**Q: What broke structurally in the Anthropic Ruby SDK's 0.1.0-alpha.1?**

Version 0.1.0-alpha.1 of the Anthropic Ruby SDK (anthropic-sdk-ruby), released on 2025-04-08, included these breaking changes, among others:

- It introduced nesting for models under deeply nested resources.
- It moved path params, the values placed in a request's URL path, into the params argument when they were not in the last position.
- It made the error hierarchy flatter.
- It improved the request options signatures.
- It added support for const enums.
- It removed the top-level type aliases to relocated classes.

Code written before that release needed checking wherever it named those models or aliases, passed path params or request options, or depended on the earlier error hierarchy.